Someone running loops in Claude Code may want to see how much of their recent usage went to skills, how much to subagents, and how much to MCPs. A breakdown along those three categories is available from one command, which Delba de Oliveira and Michael Segner mention in their token-management advice of June 30, 2026. That command is `/usage`:

```
/usage
```